Code Review, the feature in which Claude reviews pull requests in GitHub repositories, requires a Claude organization on a Team or Enterprise plan. This requirement stays in place when the developers use Claude Code through a cloud provider, whether that provider is Amazon Bedrock, Google Cloud's Agent Platform, or Microsoft Foundry.